**House style: describing a Claude Enterprise custom role in plain language**

These rules apply to anyone who turns Admin API output about a Claude Enterprise (claude.ai) custom role into a summary for managers. A permission row pairs a `resource` with the `action` granted on it.

**Rule 1: head the summary with the ID.** Write `rbac_role_01CdEfGhIjKlMnOpQrStUv` first and the `display_name` second. For roles that Anthropic provisions, the name can differ from claude.ai's label and might be changed, so the `id` is the reference that lasts.

**Rule 2: translate blanket rows precisely.** Two actions on an `organization` resource are blanket grants, each listed as one row and never expanded.

| Action | Write |
| --- | --- |
| `capability_access_all` | every product feature |
| `capability_access_all_ga` | every stable product feature, excluding those labeled beta or research preview |

**Rule 3: never report a row count as a feature count.** With a blanket row present, the role holds everything its variant describes, including features that no other row mentions.

**Rule 4: state the exclusions.** Neither blanket action covers model access, the `permission_`-prefixed admin-panel permissions, or `inference_hooks_inspection`. Credit a role with `inference_hooks_inspection` only if a row names it.

**Rule 5: name the tool for connector-tool rows.** Given this row:

```json
{"type": "rbac_role_permission", "resource": {"type": "connector_tool", "connector_id": "mcpsrv_01WxYzAbCdEfGhIjKlMnOp", "tool_name": "search_tickets"}, "action": "use"}
```

write "can use the `search_tickets` tool on connector `mcpsrv_01WxYzAbCdEfGhIjKlMnOp`". Do not shorten it to "can use the connector", since one connector and every connector are separate kinds of resource.